An engineer at a language-learning startup has grammar notes stored as database rows. She is writing the function that converts each row into something Claude can quote and attribute, and she needs the exact shape.

The target is the Claude API's `search_result` content block, which requires four fields. `type` has to be the string `"search_result"`. `source` is a string saying where the content came from. `title` is a descriptive string naming the result. `content` is an array of text blocks holding the note itself, so the note must be wrapped in a block inside an array.

```json
{
  "type": "search_result",
  "source": "https://example.com/article",
  "title": "Article Title",
  "content": [{"type": "text", "text": "The past tense is formed with -ed."}],
  "citations": {"enabled": true}
}
```

The fifth field shown, `citations`, is optional. It appears here because citations stay off unless she enables them.